The dispatch software at a freight broker already has its own job loop, which saves progress after every model request. The team wants Claude to read load postings in a browser, and worries that adopting Anthropic's SDK classes means handing that loop over.

It doesn't. The browser toolset, in beta in the Python and TypeScript SDKs, works with or without the tool runner, the SDK helper that can run the agentic loop. A hand-written loop touches the driver (the team's subclass of `BetaAbstractBrowserToolset20260801`, here `browser`) in two places:

| Step | Python | TypeScript |
| --- | --- | --- |
| Offer it to Claude | `tools=[browser]` | `tools: [browser.toJSON()]` |
| Answer a member call | `browser.tool_result(call)` | `await browser.toolResult(call)` |

A member call is Claude's request for one browser action, such as `navigate`. The team takes on one duty with the loop: the browser use tool requires stopping at a turn's first failed call, and the remaining calls are answered without being run.